Owen, who maintains an open-source parser, reads only the first few words of errors. Whenever Claude Code gives up waiting, he guesses at a setting, changes it, and runs the task again with mixed results.

The rest of the line can save him the guessing. Claude Code's `Request timed out` error means the API didn't respond before the connection deadline, and sometimes the text continues past those three words. If the continuation names an environment variable, the fix is to do what the message says.

One phrase identifies the cause directly. `No data arrived` means the body idle timeout ended the request. For a non-streaming attempt, that timeout, where it runs, defaults to 5 to 6 minutes without a response however high `API_TIMEOUT_MS` is set, so raising that variable alone doesn't move it.